Once iteration on a Claude-powered app stops, the codebase should be left at whichever version won on the eval's test split. What gets reported first is how far that version's test score moved from the starting point's test score. Each round of the hill-climbing loop already produced a test score, so both figures are on hand. This baseline-versus-winner difference is the test-score delta, the headline of the final report.